**Changes pushed to a pull request without a question first**

A change can be pushed to your pull request with an explanation waiting in the Claude Code cloud session, even though Claude never asked you first. That happens when a GitHub event, such as a failed CI check or a fresh review comment, reached Claude, Claude looked into it, was confident about the fix, and found nothing in earlier instructions that conflicted with it. This is how clear fixes are treated while auto-fix is active on the pull request.